**Combining claude.ai Project cost with other dimensions**

Pairing a Project breakdown with another dimension demands an `ending_at`, a range no longer than 3 days, and daily buckets or none; parent-organization API keys are excluded. Here `cost_type` and `token_type` don't count as other dimensions. A Project-only breakdown is capped at 3 days for `time_bucket_width` "1h" and 6 hours for "1m". Parent keys cannot group by Project tags, and group by Project ID only with daily buckets or none. These limits cover Project tags and the Enterprise-only `claude_project_id` in the Claude API's beta Get Cost By Dimension (`GET /v1/organizations/analytics/cost`).